**Q: We have about three non-managers for every manager, and I suspect that's too many bosses. Would the org-planning skill in Anthropic's human-resources plugin agree with me?**

It would. The measure you are describing is the IC-to-manager ratio, where ICs are individual contributors, the people who do not manage others. The org-planning skill of the human-resources plugin in anthropics/knowledge-work-plugins gives 6:1 to 10:1 as the healthy range for that ratio. It treats anything below 4:1 as a warning sign that the organization is top-heavy. Your ratio of roughly 3:1 falls under that 4:1 threshold, so by the skill's benchmarks your organization is top-heavy and well short of the healthy minimum of six ICs per manager.